**Q: Am I right that the road trip planner stitches the streaming previews together on the client, using something from the SDK?**

Yes. Anthropic's road trip planner quickstart folds the previews in the browser with the SDK helper `accumulateManagedAgentsEvent`, which it uses in `src/lib/use-managed-agent-session.ts`. Previews are the partial updates that the Claude Managed Agents session stream sends when `event_deltas` is requested, such as the reply arriving token by token. That file accumulates previews, appends buffered events, folds the log into turns and renders.

The second file to read is `src/lib/transcript.ts`. It folds the session's event log into renderable turns, and it also folds thread events, which come from the planner's exchange with its reviewer agent, into the rail and the chat.